**Removing a single memory from a memory store (Amazon Bedrock)**

An application that uses the Claude API through Amazon Bedrock sometimes needs to remove one memory from a memory store. It does this by sending an HTTP `DELETE` to that memory's own path, which sits under the path of the store that holds it:

```
/anthropic/v1/memory_stores/{memory_store_id}/memories/{memory_id}
```

This operation is in beta, targets exactly the memory named in the URL, and is called Delete a Memory.